**How to Prepare an Overdue-Invoice Reminder by the invoice-chase Rules**

The invoice-chase skill belongs to Anthropic's Small Business plugin in the anthropics/knowledge-work-plugins repository. Its tone-matching reference file sets out scoring logic and tone guidelines so that a reminder email fits the way a customer has paid in the past. These steps follow those rules.

1. **Pull the history.** Use the customer's QuickBooks payment history for the last 12 months.

2. **Count the invoices.** At least 3 are required for scoring. With fewer than 3, assign the default score, `occasionally-late`. The other two scores are `good-payer` and `repeat-late`.

3. **Read the tone from the score.** `good-payer` is Gentle, `occasionally-late` is Neutral, and `repeat-late` is Firm.

4. **Consolidate.** When one customer has several overdue invoices, write one email covering all of them. List each invoice with its number, amount and due date, and put the combined total after the list. Take the tone from the customer's score. The score of the most overdue invoice does not set it.

5. **Add the tone-specific content.** A Gentle email gets one acknowledgment sentence, such as "I know things get busy". A Firm email gets one deadline sentence, such as "Please remit by [date]". A Neutral email gets no addition and consists of facts only.

Steps 4 and 5 interact in a predictable way. A `good-payer` with three overdue invoices receives a single Gentle email containing three listed invoices, one combined total and one acknowledgment sentence. A customer with just two invoices on record, both overdue, receives a single Neutral email with neither an acknowledgment sentence nor a deadline sentence.